An online furniture shop runs its storefront in PHP, its inventory service in Go and a few shell scripts that make raw HTTP calls. The lead developer wants Claude features in all three and has been translating Python examples by hand, guessing at what each language's client looks like.

Hand translation is unnecessary with the `claude-api` skill, an open-source Agent Skill that gives Claude current reference material for the Claude API. It covers eight languages: Python, TypeScript, C#, Go, Java, PHP, Ruby and cURL. All eight are covered for both the Messages API and Claude Managed Agents (beta), so the storefront, the inventory service and the cURL scripts each have matching documentation on either surface.

In Claude Code, where the skill is bundled, the developer types `/claude-api` and describes the work. Because this project mixes languages, Claude asks which one applies.